Claude was in use at more than 25,000 nonprofits, Anthropic said on October 26, 2026. Anthropic described most of those organizations as small, local operations and reported that more than 75% of them had fewer than 10 Claude seats. It expected the Claude for Nonprofits plugin, the set of skills and connectors released that day, to have its biggest impact on those small, local organizations.